**`window.zoomCampaignSdk` comes back undefined on my page. What do I check?**

There are two things to confirm, according to the web troubleshooting guide in the virtual-agent skill of the Zoom plugin, a partner-built Claude plugin in Anthropic's knowledge-work-plugins repository.

One is the script itself: make sure that the script URL is reachable and that nothing is blocking it. The other is timing: make sure that initialization has completed before your code makes any method calls. The guide words these two checks as "Confirm script URL is reachable and not blocked" and "Confirm initialization completed before method calls."